**Where does my Anthropic API key go when I curl Claude on Amazon Bedrock?**

It isn't used there. A curl call to the Claude Messages API on Amazon Bedrock authenticates with AWS SigV4 request signing and your AWS credentials. As the beta API reference example shows, `--aws-sigv4` takes `"aws:amz:$AWS_REGION:bedrock-mantle"`, `--user` takes the access key ID and secret access key, and the session token goes in the `x-amz-security-token` header. The `Content-Type` and `anthropic-version` headers match the Claude API call.

```bash
curl https://bedrock-mantle.$AWS_REGION.api.aws/anthropic/v1/messages \
    -H 'Content-Type: application/json' \
    -H 'anthropic-version: 2026-10-21' \
    --aws-sigv4 "aws:amz:$AWS_REGION:bedrock-mantle" \
    --user "$AWS_ACCESS_KEY_ID:$AWS_SECRET_ACCESS_KEY" \
    -H "x-amz-security-token: $AWS_SESSION_TOKEN" \
    --max-time 600 \
    -d '{
          "max_tokens": 1024,
          "messages": [{"content": "Hello, world", "role": "user"}],
          "model": "anthropic.claude-opus-5-5"
        }'
```

The Bedrock model ID carries the `anthropic.` prefix.